Claude, as Anthropic describes it on its cybersecurity solutions page, can secure source code end to end by treating five stages of work as one continuous loop on a codebase. The stages are threat modeling, discovery, verification, triage, and patching. According to Anthropic, Claude carries context across every stage, so what was learned about a finding in the earlier stages travels with it. The page says each finding therefore arrives at the fix with its full history. Anthropic links this workflow to its blog post "Using LLMs to secure source code," dated May 27, 2026.